**Design note: an activity log that merges primary and subagent streams**

*Goal.* Build one timeline of tool activity for a Claude Managed Agents (beta) multiagent session. The inputs are the primary thread (`/v1/sessions/{session_id}/events/stream`) and each subagent's session thread (`/v1/sessions/{session_id}/threads/{thread_id}/stream`).

*Decision 1: read the subagent threads too.* The primary thread alone leaves a gap. When the server denies a subagent's tool call under the `auto` permission policy, it cross-posts nothing. The event and its error tool result are visible only on that subagent's thread stream, and because the subagent keeps running, the denial doesn't pause it for the client to notice.

*Decision 2: deduplicate client responses by call.* A `user.tool_confirmation` or `user.custom_tool_result` can be present on both the primary thread and the subagent's thread, and the copies can carry different `id` values. The merge key is therefore `type` plus `tool_use_id` for confirmations, and `type` plus `custom_tool_use_id` for custom tool results. Keying on `id` would count one answer as two.

*Decision 3: don't batch on session idle.* `session.status_idle` fires only once no thread is `running`, which can be long after a given subagent's call. The log handles a custom tool call when the cross-posted `agent.custom_tool_use` event arrives, the same moment at which the client is free to act on the call's outcome.

*Background: what the platform keeps.* Sessions are stateful resources, and their transcripts persist until you delete them. Managed Agents is not eligible for zero data retention (ZDR), apart from self-hosted Managed Agents under Legacy ZDR. That status applies to `/v1/agents`, `/v1/sessions` and `/v1/environments`.